Performance Description is the part of the AI Fluency Framework's Description competency that specifies the collaborative behavior a person wants from Claude during a project. Claude Academy's course frames it through contrasts: concise or detailed, challenging or supportive, focused on ideas or focused on analysis. It addresses how Claude engages with the person, as distinct from the output (Product Description) and the approach to the task (Process Description).